A volunteer running the website for a local animal shelter has no paid search tools and wonders whether keyword research is possible for him at all. It is. When tools are not connected, the `/seo-audit` skill in Anthropic's Marketing plugin (repository anthropics/knowledge-work-plugins) tells Claude to use web search to research the keyword landscape. The skill also has Claude include this note: "For more precise volume and difficulty data, connect an SEO tool like Ahrefs or Semrush via MCP. The audit will auto-populate with ranking data." Volume here means how much a term is searched, and difficulty means how competitive it is. The shelter can start with web search alone, and if it later connects Ahrefs, Semrush or a similar SEO tool via MCP, it gets more precise figures and ranking data filled in automatically.